**`BetaGoogleManagedProjectDataControls`**

`BetaGoogleManagedProjectDataControls` is the beta Claude API object that holds a Google Cloud project's encryption key and storage bucket settings for Claude on Google Cloud's Agent Platform. Its `type` is always `google_managed_project_data_controls`, and its other fields are `cmek`, `project_number` and `storage`. An organization has one such object for each Google Cloud project that it has proved it owns. The object can be read and updated, but it cannot be created or deleted.